**Browser pane (Claude Desktop, Code tab)**

The Browser pane is a tabbed browser inside the Code tab of Claude Desktop, where Claude Code runs. It opens documentation, issue trackers, or any other site next to your running app. Signing in to sites works in the pane, and that includes popup sign-in flows such as Google OAuth. To open it, press **Cmd+Shift+B** on macOS or **Ctrl+Shift+B** on Windows, or select **Browser**.